**Can people build skills without pushing them to the whole company?**

*We want folks on Claude Enterprise to make their own skills, maybe pass them to a teammate, but not broadcast them to everybody.*

Yes, since creating and sharing are split up. Custom roles on Claude Enterprise plans offer four separate capabilities here:

- **Create skills:** create or upload custom skills.
- **Share skills and plugins with org members:** share with specific people in the organization.
- **Share skills and plugins with groups:** share with a group in the organization.
- **Share skills with the full organization:** share skills with everyone at once.

For your case, grant the first two and withhold the last. These settings reach only members whose role is "Custom."